# Decision guide: which `status` goes in a tool result for Claude's async tools

With async tools on the Claude Messages API, available on models that support them, an application can start a slow tool in the background and report the outcome later. Each report is a `tool_result` block that carries the `tool_use_id` of Claude's call. This guide follows the choices in Anthropic's example loop, whose slow tool `run_tests` takes a `package` input.

| Situation | `status` | Example `content` |
| --- | --- | --- |
| The input is missing or invalid | `"failed"` | `Missing input: package` |
| The work has just started in the background | `"running"` | `Started the tests of api. They are still running.` |
| The background work succeeded | field omitted | `api: 227 passed, 1 failed (test_login)` |
| The background work raised an exception | `"failed"` | `api: RuntimeError: The test run was stopped.` |

**Is the input usable?** If it isn't, start nothing and answer with a failed result that says what is wrong.

**Did you just hand the work to the background?** Send a running result, meaning a block with `"status": "running"` and a sentence saying that the work is underway.

**Did the work return normally?** Put its output in `content` under the original `tool_use_id`, and leave `status` out. In the third row, one test failed, but the tool call itself completed, so the result has no `status`:

```python
{
    "type": "tool_result",
    "tool_use_id": tool_use_id,
    "content": "api: 227 passed, 1 failed (test_login)",
}
```

**Did the work raise?** Reuse the original `tool_use_id`, set `"status": "failed"`, and write three things into `content`: the package name, the type of the error and its message.

The example therefore uses `"failed"` at two moments: immediately, for input that is rejected, and later, for background work that ended in an exception.